**Q: Every Friday I type basically the same request into Claude Cowork to get my weekly summary. Is there a way to stop repeating myself?**

Yes, use a scheduled task. In Claude Cowork, a scheduled task is a job you describe once, which Claude then runs automatically on a recurring basis or whenever you trigger it on demand. Each run delivers a finished output, such as a report, a briefing, or a summary, so you no longer start the task from scratch every week. For your Friday summary, write the request one time, choose a weekly cadence, and review the result when it's ready. Scheduled tasks are offered on all paid plans: Pro, Max, Ultra, Team, and Enterprise.